Marcus, a new hire, has pointed `ANTHROPIC_BASE_URL` at his company's gateway, which exposes the Anthropic Messages format. He opens `/model` in Claude Code expecting to see the gateway's models, and none of them appear.

Gateway model discovery, which queries the gateway's `/v1/models` endpoint at startup and adds the results to the picker, is off by default. The default exists so that a gateway backed by a shared API key doesn't surface every model that key can access to every user. Marcus can enable it in his own environment:

```bash
export CLAUDE_CODE_ENABLE_GATEWAY_MODEL_DISCOVERY=1
```

An administrator can set the same variable through managed settings instead. Because the query happens at startup, Marcus sets the variable before launching Claude Code. Discovery doesn't run if any `CLAUDE_CODE_USE_*` provider variable is set.